**`--start-dir` on the self-hosted runner**

`--start-dir` is an option of Claude Code's self-hosted runner, added in version 2.1.330. It has Claude start its work in a folder of a repository. Settings and hooks are not affected: they load the same way they would without the option. The same choice can be made with an environment variable.

```
--start-dir
SELF_HOSTED_RUNNER_START_DIR
```